Delete Session Resource, the Claude API's beta endpoint for removing a resource from a Managed Agents session, answers a successful call with status 200 and a JSON body like this:

```json
{
  "id": "sesrsc_011CZkZBJq5dWxk9fVLNcPht",
  "session_resource_id": "sesrsc_011CZkZBJq5dWxk9fVLNcPht",
  "type": "session_resource_deleted"
}
```

The session resource ID in this example begins with the prefix `sesrsc_`. The `id` field is deprecated and duplicates `session_resource_id`.